# Decision guide: which usage field should a Claude Code status line read?

A status line script prints the bar at the bottom of Claude Code from JSON that arrives on stdin. Usage data lives in the `rate_limits` object, which covers two situations: claude.ai subscription rate limits and a Claude apps gateway spend limit. The object shows up only after the first API response in either case.

**You subscribe to claude.ai Pro, Max, or Ultra.** Read `rate_limits.five_hour` for the rolling window and `rate_limits.seven_day` for the weekly one. The object can contain these windows, so check each before printing it. Label them `5h:` and `7d:`.

**You work behind a Claude apps gateway with spend limits.** Read `rate_limits.spend_limit`, whose fields include `used_percentage`, `used_usd` and `limit_usd`. The gateway may not report the dollar fields. With `used_usd` present, print an amount such as `spend: $314.12 / $500`. Without it, print a percentage such as `spend: 63%`.

**Neither applies.** The object is absent, and the script prints `[model]` alone.

**One script must serve everyone.** Collect the segments that exist and join them after the model name as `[model] | segments`, as this Python excerpt does:

```python
parts = []
rate = data.get('rate_limits', {})
five_h = rate.get('five_hour', {}).get('used_percentage')
week = rate.get('seven_day', {}).get('used_percentage')

if five_h is not None:
    parts.append(f"5h: {five_h:.0f}%")
if week is not None:
    parts.append(f"7d: {week:.0f}%")

spend = rate.get('spend_limit', {})
if spend.get('used_percentage') is not None:
    if spend.get('used_usd') is not None:
        parts.append(f"spend: ${spend['used_usd']} / ${spend['limit_usd']}")
    else:
        parts.append(f"spend: {spend['used_percentage']:.0f}%")

if parts:
    print(f"[{model}] | {' '.join(parts)}")
else:
    print(f"[{model}]")
```